`download_started`, `download_completed` and `download_failed` are the three entry types for file downloads in the Claude API's browser use tool (`browser_toolset_20260801`). Your application places them in the `state_changes` array of a `browser_state` block, the structured report it attaches to a tool result. Each type declares its own fields, and an entry may carry no others.

| `type` | Required | Optional |
| --- | --- | --- |
| `download_started` | `download_id`, `url` | none |
| `download_completed` | `download_id`, `url` | `path`, `size_bytes` |
| `download_failed` | `download_id`, `url` | `error` |